**An object typed `"tool_uses"` with a number of 0 or more**

Zero is the lowest number allowed in the `value` field of this Claude beta Messages API object:

```json
{"type": "tool_uses", "value": 0}
```

The type string is the plural `"tool_uses"`, which differs from the singular `"tool_use"` found on tool use blocks such as `BetaToolUseBlock`. This pairing of a `"tool_uses"` type with a numeric `value` is the shape defined by `BetaToolUsesKeep`.